**Lifetime of an altered file in a `read_only` directory**

The directory of a `read_only` memory store in a Claude Managed Agents self-hosted sandbox (beta) can hold files that `bash`, a custom tool or a sandbox-served MCP server has altered. Such a file keeps its altered content until one of two events. Either the memory gets a new version in the store, and the worker's next sync overwrites the file with it, or the worker finishes with the session and removes the directory.